After each deploy, a comic-book lettering tool's release script fetches the full catalog of Claude add-ons and loops through it to find one entry, only to log which revision is newest.

The add-on is an Agent Skill on the Claude API, a folder of instructions, scripts and resources, and it can be looked up directly. In the Python SDK, `client.skills.retrieve()` takes a `skill_id` and returns details about that one Skill. They include `display_name`, `latest_version_id` and `created_at`, so the loop is unnecessary:

```python
client = anthropic.Anthropic()

skill = client.skills.retrieve(skill_id="skill_01AbCdEfGhIjKlMnOpQrStUv")

print(f"Skill: {skill.display_name}")
print(f"Latest version: {skill.latest_version_id}")
print(f"Created: {skill.created_at}")
```

The release log needs `latest_version_id`. Listing with `client.skills.list()` remains the call for seeing all Skills available to the workspace.